When the user's company is the controller, the `dpa-review` skill from the privacy-legal plugin in Anthropic's claude-for-legal repository has Claude run a "protective review" against the controller-side playbook. The skill's view is that vendor Data Processing Agreements (DPAs) "try to give us nothing." If a vendor DPA has no subprocessor list, Claude is to require a published current list plus advance notice per the playbook. If it grants no audit rights at all, Claude is to require at minimum an independent audit report, also per the playbook.